A developer changes the model that a Claude app uses, reruns the eval, and wants proof that the new model really handled the cases and was priced at its own rate. Configuration cannot give that proof, since it only states the intent. The API response reports which model answered, and cost is derived from that report. For this reason, runners in the `/claude-api build-eval` workflow fill the `model` field of each `results.jsonl` row from the response.